### When your organization has switched cloud sessions off

An organization can have Claude Code cloud sessions disabled by policy. In that case, sending from the terminal with `claude --cloud <session-id>` returns `Cloud sessions are disabled by your organization's policy. Contact your organization admin to enable them.` As the text says, the person to ask is your organization admin. The policy responsible is named `allow_remote_sessions`, and this error means it is off. If your message names a credential in use by the session instead, you are looking at a different case.